# Agent versions and the references that hold them

In Claude Managed Agents, a beta feature, an agent definition names the model the agent runs on. Anthropic does not move an agent to a newer model. The developer makes that change, and must finish it before the retirement date shown on the Model deprecations page. The responsibility covers agents, their advisor models (second models that agents consult), agents listed by other agents, existing sessions and scheduled deployments.

The work extends beyond one edit because updates are versioned. Each update to an agent creates a new agent version, and some references continue to name the earlier one. A version pin, meaning a specific version given when a session is created, is one such reference. Scheduled deployments and other agents' lists are the remaining two.

For an agent whose own model or advisor model is retiring, the repair starts with an update. That update replaces the whole `model` value, so any model settings worth keeping have to be sent again. Code that pins a version must afterwards pin the new one.

Lists impose an order. Suppose agent A lists agent B, and B's model is retiring. B is updated first, which creates its new version. A is updated second, so that its list references that new version of B.

The second step has a consequence of its own: A now has a new version. If agent C lists A, or a schedule or pin names A's old version, each of those has to be moved as well. The process continues outward until no reference names an outdated version. On Amazon Bedrock, parts of this description don't apply as written.